**Does the `Anthropic` NuGet package come with the clients for Bedrock, Foundry and Google Cloud, or are those extra?**

They're separate. The Anthropic C# SDK supports each cloud platform through its own package:

| Package | Platform |
| --- | --- |
| `Anthropic.Bedrock` | Amazon Bedrock |
| `Anthropic.Aws` | Claude Platform on AWS (beta) |
| `Anthropic.Vertex` | Claude Models on Google Cloud (Google managed) |
| `Anthropic.GoogleCloud` | Claude Models on Google Cloud (Anthropic managed), client in beta |
| `Anthropic.Foundry` | Microsoft Foundry |

Two pairs are easy to mix up. On AWS, Amazon Bedrock and Claude Platform on AWS use different packages. On Google Cloud, the choice turns on who manages the offering: `Anthropic.Vertex` for Google managed and `Anthropic.GoogleCloud` for Anthropic managed.